A merchant who runs a store on Subbly, the ecommerce platform, may want an AI assistant to handle products, bundles, subscriptions, customers, orders, coupons and webhooks. The same merchant may want a custom storefront built on the Subbly SDK and cart widget. Both kinds of work are covered by one plugin in the Claude marketplace, which links the assistant to Subbly and is named Subbly Ecommerce Toolkit.